Rillet, the agentic ERP powered by Claude, accepts questions about a company's finances. A user can ask about revenue, cash, spend or balances, and AI agents then investigate. The material they draw on is live general ledger data and source transactions. Rillet's Claude Marketplace listing places this capability under the heading "Get instant financial intelligence."